Fantasy-football rankings take a lot of intermediate math. A developer wants Claude Sonnet 5.5 to fetch 200 players' stats, write them to a file, average them, and hand back only the top ten. He wonders how long Anthropic's side holds those working files.

The feature for this job is programmatic tool calling, where Claude's code calls his stats tool from a sandboxed code execution container and only the final output enters the context window. It needs the code execution tool at version `code_execution_20260120` or later on the Messages API.

The answer to his question is up to 30 days. Programmatic tool calling is built on code execution containers, and container data, including execution artifacts and outputs, is retained for that long. That retention is why the feature does not qualify for zero data retention (ZDR).